**Where Claude's thinking runs, and who controls it**

Thinking is the Claude feature that lets the model reason through a problem before it writes an answer. Every Claude model offers it. What varies is the product through which a developer reaches the model, and how much control that product hands over.

The Messages API gives control to the request. Thinking is on by default there, and on any model where it happens to be off by default, the request switches it on by including the `thinking` field. Managed Agents takes the opposite approach: thinking is always on, Managed Agents chooses the thinking configuration, and an agent definition contains no `thinking` field at all.

Platform coverage falls into two groups. Three platforms offer thinking for all models through both the Messages API and Managed Agents:

- the Claude API
- Claude Platform on AWS
- Claude Models on Google Cloud (Anthropic managed)

Four other platforms offer thinking for all models through the Messages API:

- Amazon Bedrock
- Amazon Bedrock (bedrock-runtime)
- Claude Models on Google Cloud (Google managed)
- Microsoft Foundry

The names are easy to confuse. Claude Platform on AWS belongs to the first group, while both Amazon Bedrock entries belong to the second. The Google Cloud offering splits in the same way, with the Anthropic managed version in the first group and the Google managed version in the second. The Messages API is the route that all seven platforms share.